Live customers of a ski-rental reservation assistant are seeing failed replies, and Mateo Rossi has ruled out his own recent changes. His habit with other tools is to post in a developer chat group and wait for someone to recognize the symptom.

For production issues with the Claude API, help comes from support at https://support.claude.com/. That is separate from the Claude Platform release notes, which announce updates to beta features, the experimental capabilities enabled through the `anthropic-beta` header.

Reading the error first can save the trip. A `400` saying "Unexpected value(s) ... for the `anthropic-beta` header" means an invalid beta name or a beta that his organization can't access, and the message suggests checking platform.claude.com/docs or retrying without the header. That error body also includes a `request_id`, such as `req_011CcnGfC9fELffo2EALu4Wd`, which identifies the failed request. If the live problem persists, Mateo contacts support.